# Design note: one symptom, two places to fix it in Claude for M365 connectors

In a third-party platform deployment of the Claude for M365 Office add-ins, an MCP (Model Context Protocol) server can reach the connector menu in two ways: as an entry in `mcp_servers`, or from the Enterprise Admin Console. The authentication symptoms are the same for both, while the controls differ. Identify where the server was defined before changing anything.

| Situation | Server in `mcp_servers` | Server from the Enterprise Admin Console |
| - | - | - |
| HTTP 401 error, first check | Confirm that the names and values in the entry's `headers` are still valid on the server. | Confirm that the entries under "Headers" are still valid on the server. |
| HTTP 401 error, credential or sign-in needed | If the entry has no `headers`, add the expected credential in `headers`. If users should sign in with OAuth, set `"discover": true`. | If the server needs a credential, set "OAuth" to "Auto-register (dynamic client registration)" so that members sign in. |
| "Connect" shown for a server with no authentication | Set `"discover": false` on the entry. | Add one or more entries under "Headers", such as `X-Tenant-ID`, and set "OAuth" to "None". |

Two of the Enterprise Admin Console fixes place a demand on the server. Choosing "Auto-register (dynamic client registration)" means the server has to meet the add-in's OAuth sign-in requirements. Adding a header such as `X-Tenant-ID` works only if the server allows that header under the CORS requirements for connectors.

An unwanted "Connect" means the add-in is offering a sign-in that the server can't complete. With either type of server, a running add-in may still show it after the fix until the add-in reloads.